Collapsing a double space in the middle of an already-sent sentence is an edit to a Claude API conversation; removing a newline from the end of the same text block is not. Nor is it an edit to drop a text block that holds only whitespace, or to send content as a plain string once and as a single text block later. This line between interior whitespace and the tolerated cases belongs to the preserved-thinking check, which validates replayed `thinking` blocks against their conversation on models such as Claude Fable 5.1 and Claude Haiku 5.5.